Tomoko, a contractor building an internal dashboard for a publishing house, notices that her screen shows fewer permissions for the editors' role than the administrator expects. Her first fix, sending `page=2`, treats `page` as a page number, which it is not.

The Claude API's List RBAC Role Permissions endpoint (Claude Enterprise organizations only) lists what a role grants and paginates with a cursor. Each response carries `has_more`, a boolean saying whether results remain beyond this page, and `next_page`, an opaque cursor string or null. Opaque means the token is passed back unchanged. Tomoko copies the `next_page` value into the `page` query parameter of the following request:

```bash
curl "https://api.anthropic.com/v1/organizations/rbac_roles/$RBAC_ROLE_ID/permissions?page=eyJjdXJzb3IiOiAicmJhY19yb2xlXzAxIn0" \
    -H 'anthropic-version: 2026-10-21' \
    -H "Authorization: Bearer $ANTHROPIC_API_KEY"
```

She repeats the call with each new token until `has_more` is false.